**Set `max_list_cost.amount` to `"75"` for a $75 cap. Session hit the budget almost immediately. Bug?**

No, that value is 75 cents. A session budget in Claude Managed Agents (beta) caps what a session spends, and its `max_list_cost.amount` is expressed in cents. A $75 cap is `"7500"`.

| `max_list_cost.amount` | Cap |
|---|---|
| `"500"` | $5.00 |
| `"7500"` | $75.00 |
| `"25000"` | $250.00 |

Reading the number as dollars overstates the cap a hundredfold: `"25000"` looks like $25,000 but allows $250.00. Since your session was created with a budget, you can raise it to `"7500"`, and any dynamic workflow runs that the budget paused will resume.